**Q: Here's my working hello-world call to Claude in C#. Where does the memory tool slot in, and do I need extra imports?**

It goes in the `Tools` list, and your existing `Anthropic.Models.Messages` import covers it, because the memory tool is non-beta in the Claude API C# SDK. The class is `MemoryTool20250818`, wrapped in a `ToolUnion`:

```csharp
var message = await client.Messages.Create(new MessageCreateParams
{
    Model = "claude-opus-5-6",
    MaxTokens = 1024,
    Tools = [new ToolUnion(new MemoryTool20250818())],
    Messages = [ new UserMessageParam { Content = "Hello, Claude" } ],
});
```

The call stays on `client.Messages.Create`, with no switch to `client.Beta.Messages.*` and no `Betas` entry for this feature. Copy the date suffix `20250818` exactly, since it is part of the class name.